The Claude Console wizard is finished, and a developer at a furniture maker is filling in the deployment manifest for an assembly-instructions translator. The service authenticates with a JWT-SVID, the signed identity token from SPIRE. One question remains: how does the running service know which of the company's matching rules applies to it?

Workload Identity Federation answers this with the federation rule's ID. A federation rule maps a SPIFFE ID and audience to an Anthropic service account, and its ID begins with `fdrl_`. After creating the rule, the developer copies that ID into an environment variable on the workload:

```text
ANTHROPIC_FEDERATION_RULE_ID=fdrl_...
```

The prefix helps avoid mix-ups. An `fdis_...` value identifies the federation issuer and an `svac_...` value identifies the service account, so neither belongs in this variable. In Python, `anthropic.Anthropic()` reads it alongside the other federation variables.